Tomasz blocked staff at his game studio from adding local MCP servers, yet some servers still run. In Claude Desktop on third-party (3P), setting `isLocalDevMcpEnabled` to `false` while leaving `isDesktopExtensionEnabled` unset restricts MCP servers to these:

* Servers in `managedMcpServers`.
* Servers of plugins in the organization plugins directory, including local servers but not `.mcpb` or `.dxt` files.
* Remote servers that other installed plugins bundle, whether the plugins come from the organization's marketplaces or from users.
* In Code sessions, remote servers that users define in Claude Code's own configuration.
* In Code sessions on Claude Desktop 20.24353.0 or later, local servers of plugins that the organization requires or installs automatically from `allowedPluginMarketplaces`.

Tomasz can stop the last group by also setting `isDesktopExtensionEnabled` to `false`. Because the **Allow desktop extensions** switch looks off while unset, he turns it on and off again and saves.